The readiness checkpoint is the second prioritization checkpoint in the agent playbook of Anthropic's forward deployed engineering (FDE) team. It looks at what a build will require and asks whether each of five items is in place or has a firm date: systems and environments, process knowledge, data access, people, and security and compliance. Only then is a dedicated team assigned. The playbook notes that a use case can be agent-shaped and valuable but still not ready to build.